Collecting two student samples after an annotation task, and re-modeling the annotation move if neither identifies the central idea, is the kind of concrete mid-lesson check a differentiated English language arts plan must contain. Vague monitoring such as circulating and observing is rejected. The plan also needs an exit ticket whose three buckets (Got it, Almost there, Needs re-teaching) spell out what earns each one in this lesson, for example naming the central idea and citing two pieces of text evidence for Got it. Together these make up the Formative Check required by `k12-lesson-differentiation`.